**Following Claude's work and asking a quick question on the side**

Kenji is a data analyst cleaning up a reporting script in the Code tab of Claude Desktop. He loses track of what Claude intends to do next, and his stray questions about syntax clutter the main thread.

His organization has a third-party (3P) deployment, where v3.1623.0 (2026-10-20) added several aids to Code tab sessions. Claude's plan is shown, and a next-step box appears at the end of a turn. Suggested next actions give him options for carrying on.

For the stray questions, Kenji types `/btw`, which opens a side chat in a pane. The same release placed permission requests, questions from Claude and suggested tasks in the conversation itself, so that is where he looks when Claude needs an answer.